**Zoom Video SDK Linux error codes 4001, 4002, 5001 and 5002**

Error 4002 in the Zoom Video SDK for Linux is named `Session_Audio_No_Microphone`, and 4001 just before it is `Session_Audio_Error`. On the video side, 5002 is `Session_Video_Device_Error` and 5001 is `Session_Video_Error`. The Zoom plugin's Linux reference (anthropics/knowledge-work-plugins) gathers these four values under the comment "Audio/Video errors", each carrying the prefix `ZoomVideoSDKErrors_`, as members of the enum `ZoomVideoSDKErrors`.

```cpp
ZoomVideoSDKErrors_Session_Audio_No_Microphone = 4002,
ZoomVideoSDKErrors_Session_Video_Device_Error = 5002,
```